# Design Note: Saving Claude Agent SDK Plans for Human Review

**Context.** Plan mode in the Claude Agent SDK (`permission_mode="plan"`, Python) has the agent draft a plan without acting on it. For high-stakes work such as reorganizing a team or making a major infrastructure change, it enables the cycle "plan → review → approve → execute". Stakeholders review a saved plan file, so the design must produce that file or report clearly that it could not.

**Decision.** Follow the priority-based fallback in the Claude Cookbook's chief of staff notebook, which is configured for `claude-opus-5-5`.

1. **Message stream.** The plan is read from the agent's own response first.
2. **Write tool captures.** While streaming, the program monitors Write tool calls and keeps the `content` parameter of each. This recovers a plan that the agent saved to disk against the prompt's instructions.
3. **Claude's internal plan directory.** As a safety net, the program checks `~/.claude/plans/` and reads its most recent file. A file older than 5 minutes is disqualified:

```python
max_age_seconds = 300
file_age = datetime.now().timestamp() - os.path.getmtime(most_recent)
if file_age > max_age_seconds:
    return None, None
```

Here `most_recent` is the path of the newest `*.md` file in that directory.

**Failure behavior.** Each tier runs only when the earlier ones found nothing. If none succeeds, a `RuntimeError` is raised. Its text lists the message stream, the Write tool and `~/.claude/plans/` as the locations checked, plus any paths that Write tried to use.

**Handoff to execution.** The notebook stores plans as `chief_of_staff_agent/plans/plan_*.md`. A reviewer reads the file first. On approval, a new query goes out with `continue_conversation=True` and without `permission_mode="plan"`, which lets the agent carry the plan out.